Clients, professors, co-counsel and courts all receive status updates from law school clinics, and a single case with a single set of facts calls for a completely different document depending on which of them is reading. The enormous number of such updates is the reason that the `status` skill gives for its existence. That skill is part of the legal-clinic plugin in the GitHub repository anthropics/claude-for-legal, published by Anthropic.